An Enterprise Admin API key, sent in the `x-api-key` header, is the credential for the Claude Tag API (beta, Claude Enterprise organizations only). The key must be bound at the organization level, meaning it belongs to the organization as a whole, and your primary owner can provide one. Scopes then decide what it can do: `read:claude_tag` covers reads and `write:claude_tag` covers changes. Sending another kind of key produces `403` with `organization_level_scoped_api_key_required`, while a key that lacks the needed scope produces `403` with `api_key_scope_missing`.